**`network`, `filesystem` and `ripgrep` in the TypeScript Agent SDK's `SandboxSettings`**

`network`, `filesystem` and `ripgrep` are three object-valued fields of `SandboxSettings`, the type of the `sandbox` option of `query()` in the TypeScript Agent SDK. `network` takes a `SandboxNetworkConfig` with network-specific sandbox configuration. `filesystem` takes a `SandboxFilesystemConfig` for read/write restrictions. `ripgrep` configures a custom ripgrep binary for sandbox environments. Each of them defaults to `undefined`.

```typescript
network?: SandboxNetworkConfig;
filesystem?: SandboxFilesystemConfig;
ripgrep?: { command: string; args?: string[] };
```